**Quick one: `status`, `review_date`, `previous_status`, `action` on an attestation activity. OCSF destinations?**

For an `org_security_control_attestation_updated` activity (a Security posture activity in Claude's Compliance API), the OCSF 1.6.0 mapping splits the four fields between two objects and copies each one unchanged:

| Activity field | OCSF attribute | Meaning |
| --- | --- | --- |
| `status` | `entity.data.status` | The attestation's value |
| `review_date` | `entity.data.review_date` | The attestation's end date |
| `previous_status` | `unmapped.previous_status` | The value before the change |
| `action` | `unmapped.action` | The raw action |

Current details sit under `entity.data`, while the earlier value and the raw action sit under `unmapped`. The `action` field also determines `activity_id`. If one of these fields is absent or `null`, omit its attribute.